**PowerShell and the Claude Code background service on Windows**

The background service, which hosts Claude Code background sessions, is started through PowerShell on Windows so that it survives closing the terminal. Claude Code picks PowerShell 7 when it's installed and Windows PowerShell 5.1 otherwise. If neither can run, Claude Code starts the service directly. A policy that blocks only PowerShell therefore doesn't cause the `EUNKNOWN` start error. Versions before v2.1.212 relied on Windows PowerShell 5.1 alone.